`client.beta.organization.claude_tag.bundles.retrieve` reads one Bundle in the Python SDK. A Bundle is a Claude Tag named set of access, such as connectors and repositories, for Claude in Slack. The method takes the Bundle's ID, which starts with `capp_`. It belongs to the Claude Tag API, in beta and available to Claude Enterprise organizations only.

```python
client = anthropic.Anthropic()

bundle = client.beta.organization.claude_tag.bundles.retrieve(
    "capp_011CZkZjLP1cWxj5EtMmdgbq"
)

print(bundle.display_name)
```